A legal operations manager, Sam, finds the bracketed labels in a draft untidy and suggests replacing all of them with one note telling the reviewer to check everything.

The dsar-response skill in Anthropic's privacy-legal plugin (claude-for-legal repository) says never to strip or collapse these tags. Citations retrieved by a tool keep their source tag: `[Westlaw]`, `[issuing authority site]` or the MCP tool name. Web-search citations remain `[web search — verify]`, and citations the user supplied remain `[user provided]`. Model-knowledge citations carry one of three tiers, `[settled]`, `[verify]` or `[verify-pinpoint]`, instead of one blanket "verify" tag. The skill's reason is that tiering surfaces the real verification work, since "a reader who verifies everything verifies nothing." Sam's single note would hide from the reviewing attorney where each citation came from.